**Our staff groan whenever mandatory training comes up. Does Anthropic suggest anything livelier for teaching retail teams about AI?**

It does. Anthropic's Enterprise AI Transformation Guide for Retail tells retailers not to overlook the power of experiential learning, and hackathons are its first example. According to the guide, hackathons inject energy into what could otherwise feel like mandatory training. The reasoning it gives is that "when teams compete to solve real business problems using AI, learning happens organically."